**Long instructions and wrapper scripts on self-hosted runners**

Oleg operates self-hosted runners for Claude Code at a publishing company. Jobs with very long system prompts used to fail at launch. He also maintains a wrapper script that tacks the house style rules onto each launch with `--append-system-prompt`.

Claude Code 2.1.281 (September 23, 2026) touched both matters. It changed self-hosted runners to pass system prompts to Claude Code as private files instead of command-line text, so large prompts no longer fail the launch. The change requires action from anyone who appends prompt flags. A wrapper or `command` hook that appends `--system-prompt` must switch to `--system-prompt-file`, and one that appends `--append-system-prompt` must switch to `--append-system-prompt-file`. Oleg saves the style rules in a file and edits his wrapper to use `--append-system-prompt-file`.